Reading through a transcript, a technical writer named Owen finds a line that nobody remembers typing and that doesn't sound like Claude. It describes the conversation instead of taking part in it.

Owen's transcript came from the Compliance API endpoint `GET /v1/compliance/apps/sessions/local/{local_session_id}/messages`, and the odd message has `provenance.type` set to `synthetic_marker`. The endpoint generated it; neither party sent it during the session. A marker indicates one of three things, and its text names the cause: the prompt history diverged from what was captured, the request's `system` field was present but is not shown, or earlier turns that a request re-sent as history were withheld.

Owen should display these messages as notes, separate from the dialogue. If a marker reports a mismatch with captured history, that can come from normal request or client processing and not only from client modification.